**Passing input to a skill in Claude Code or the Claude Agent SDK**

An Agent Skill, packaged as a `SKILL.md` file, can receive arguments, both in Claude Code and in a Claude Agent SDK session. Substitutions are the mechanism for this. The full substitution table in the Claude Code skills guide includes named arguments along with a family of variables written `${CLAUDE_*}`. For basic argument passing, the substitutions to learn first are `$ARGUMENTS`, `$0`, and `$1`.